A maintainer whose Claude Code plugin marketplace isn't fetched from a `github` or `git` source under `github.com/anthropics/` has to avoid more than the official marketplace names. Two further groups follow the same rule. `healthcare`, `claude-community`, and `claude-plugins-community` are the reserved community marketplace names, while `claude-plugin-directory` and `anthropic-plugin-directory` are the reserved plugin directory names.